Step 3 of `reg-gap-analysis`, a skill in the AI Governance plugin of Anthropic's claude-for-legal repository, has Claude diff every extracted requirement against the company's current state. Current practice is drawn from the plugin's `CLAUDE.md`, the AI policy, the use case registry (the record of AI the company actually runs) or assessment practice. Each entry also states what is missing, the effort to close and the risk of non-compliance. Part of the template reads:

```markdown
**Regulation says:** [requirement, quoted or paraphrased]

**Gap:** [None | Partial | Full]

**Risk of non-compliance:** [penalty range, enforcement likelihood, reputational]
```

A missing item must be described specifically; "more documentation" is too vague.